# Controlling SSH sessions in Claude Desktop: an overview

An SSH session in Claude Desktop runs Claude Code on a remote machine. Two machines are therefore involved, the user's computer and the remote host. An organization governs both with Claude Code's managed settings, which are settings that an administrator deploys.

The machine that receives the settings depends on the goal. Managed settings on users' computers limit where sessions run. Enforcing hooks calls for managed settings on the remote machine.

Two keys decide where Desktop runs Claude Code sessions, and an administrator can deploy either one or both to each user's computer:

| Key | Effect |
| --- | --- |
| `sshHostAllowlist` | Limits SSH sessions to approved hosts |
| `disableDesktopLocalSessions` | Turns off local sessions |

The allowlist has a narrow scope. It determines which hosts Desktop connects to and does not govern network egress. An organization that needs a hard boundary pairs it with its network or zero-trust controls.

The sign-in method also matters. The steps for users' computers are meant for people who sign in to Desktop with a Claude account. When Desktop uses a third-party provider, SSH sessions are off by default, and setting `sshHostAllowlist` can turn them on. A key deployed as a restriction can thus enable the feature in that setup, so an administrator with a third-party provider should read the third-party SSH guide before deploying any settings key.